Greg Schloemann is a VP in the AI Transformation Office at World Wide Technology (WWT), a global technology solutions provider. In Anthropic's case study of the company, he identifies the biggest win from adopting Claude: moving from idea to prototype to production much faster than WWT otherwise would. On that path, business teams prototype tools in Claude and engineers harden the ones that prove themselves into enterprise applications.